**Q: No Homebrew on my Linux box. Can I still get `ant`, Anthropic's CLI for Claude Platform?**

Yes. The Homebrew route is the one listed for macOS, and Linux uses the curl installer. This command works on Linux, macOS, and Windows Subsystem for Linux (WSL):

```bash
curl -fsSL https://platform.claude.com/install/ant.sh | sh
```

If you later set up a Mac, you can pick between that same curl command and Homebrew, which installs from Anthropic's tap:

```bash
brew install anthropics/tap/ant
```

Either one gives you the `ant` command, which you can then use to sign in for local Claude API development with `ant auth login`.